Ice Blue and Crisp White are the two colors that the Arctic Frost theme assigns to backgrounds. Arctic Frost belongs to the theme-factory skill in Anthropic's anthropics/skills GitHub repository. Ice Blue (`#d4e4f7`) is used for light backgrounds and highlights, while Crisp White (`#fafafa`) is used for clean backgrounds and text. Each color therefore pairs a background role with one other job.